# How the Zoom MCP Server Authenticates Users

The partner-built Zoom plugin in Anthropic's knowledge-work-plugins repository is a Claude plugin for planning, building and debugging Zoom integrations. Its `zoom-mcp` skill contains an OAuth setup guide for the Zoom MCP (Model Context Protocol) server, which exposes Zoom tools to Claude.

The path that the guide documents is a **General app** using **user-level OAuth**. Under this model every user authorizes with their own Zoom account. Authorization yields a bearer token, and the connector bundled in the plugin's `.mcp.json` file passes that token along.

Creating the app starts at marketplace.zoom.us, under Develop → Build App. The developer creates a General app, configures it for user-level OAuth and sets a redirect URL for the client or local test environment. The client ID and client secret are noted for later use.

Scopes are the permissions that the app requests. For the main Zoom MCP connector, the plugin's minimum recommendation is a General app with user-level OAuth and seven granular MCP scopes on that same app:

- `ai_companion:read:search`
- `meeting:read:search`
- `meeting:read:assets`
- `cloud_recording:read:list_user_recordings`
- `cloud_recording:read:content`
- `docs:write:import`
- `docs:read:export`

The last two also govern the dedicated Zoom Docs MCP connector. There, `docs:write:import` is added if Docs creation is wanted, through the `create_file_with_content` tool. `docs:read:export` is added for Docs retrieval, through `get_file_content`, which reads file content in Markdown format. The token for that connector is exported as `ZOOM_DOCS_MCP_ACCESS_TOKEN`. Whiteboard MCP has a separate scope set, which the plugin covers in its whiteboard skill.